Travel search is a non-promptable offering on Claude Platform, which classifies products built on Claude as promptable or non-promptable by what end customers can do. End customers describe a trip in their own words, and the product returns only hotels or flights from the developer's inventory. The reason for the classification is limited output. Travel search shows that accepting freely worded requests is compatible with being non-promptable when the results are restricted in this way.